**New to the Claude C# SDK. My app builds a JSON schema at runtime, so there's no class for it. How do I make Claude's reply follow it?**

Use structured outputs with a raw schema. In `MessageCreateParams`, set `OutputConfig` to an `OutputConfig` whose `Format` is a `JsonOutputFormat`. Its `Schema` is a `Dictionary<string, JsonElement>` with one entry per schema key: `type`, `properties`, `required` and `additionalProperties`. Build each value with `JsonSerializer.SerializeToElement(...)`, then send the request through `client.Messages.Create`. Set `additionalProperties` to `false` on every object.

```csharp
using System.Text.Json;
using Anthropic;
using Anthropic.Models.Messages;

var client = new AnthropicClient();

var response = await client.Messages.Create(new MessageCreateParams
{
    Model = Model.ClaudeOpus5_6,
    MaxTokens = 1024,
    Messages = [
        new UserMessageParam { Content = "Extract the contact: John Smith (john@example.com)" }
    ],
    OutputConfig = new OutputConfig
    {
        Format = new JsonOutputFormat
        {
            Schema = new Dictionary<string, JsonElement>
            {
                ["type"] = JsonSerializer.SerializeToElement("object"),
                ["properties"] = JsonSerializer.SerializeToElement(new
                {
                    name = new { type = "string" },
                    email = new { type = "string" },
                }),
                ["required"] = JsonSerializer.SerializeToElement(new[] { "name", "email" }),
                ["additionalProperties"] = JsonSerializer.SerializeToElement(false),
            },
        },
    },
});
```